**Workspace rate limit entries have `rate_limit_id` where I expected `id`. What does it refer to, and what else is on the entry?**

An entry from the workspace endpoint of Claude's Rate Limits API (`/v1/organizations/workspaces/{workspace_id}/rate_limits`) has six fields: `workspace_id`, `rate_limit_id`, `type`, `group`, `models` and `limits`. Its `type` is `"workspace_rate_limit"`, whereas organization entries use `"rate_limit"`.

In Anthropic's example responses, `rate_limit_id` equals the `id` of the organization-level entry for the same group. The "Claude Opus 5.5" group has `"id": "rlt_01NwFawrTvAijwqn8AjKVBPS"` at the organization level and `"rate_limit_id": "rlt_01NwFawrTvAijwqn8AjKVBPS"` on the workspace entry. An organization entry's own `id` differs for each organization. For a key that holds across organizations, use the `id` inside `group`, which has the `rlg_` prefix and never changes.